**Q: I assumed Claude Code loads all my skills into every conversation, the same as CLAUDE.md. Is that how it works?**

No, the two differ in scope. CLAUDE.md files are always loaded in Claude Code and shape every interaction. A skill, which is a reusable workflow defined in `.claude/skills/`, is loaded on demand. That happens in one of two ways: someone invokes it explicitly with `/skill-name`, or Claude matches the current task to the skill's description field. Anthropic's April 7, 2026 subagents guide concludes from this that skills are the right place for workflows that should be available without being applied to every prompt. Instructions meant to influence every interaction suit CLAUDE.md, since it is read at the start of each conversation.